# Worked example: matching a Compliance API event to a setup script

An engineer finds an `environment_updated` activity in the Claude Compliance API feed (`GET /v1/compliance/activities`) and wants to know whether the script now in the environment is the one saved in that update. Entries in the activity's `updates` array come in nine types (`name`, `description`, `visibility`, `network`, `metadata`, `init_script`, `environment_variables`, `packages`, `products`). This update contains two entries.

**The `init_script` entry.** The init script is called the setup script in Claude Code. Its text is never recorded; the entry holds only `previous_size_bytes`, `current_size_bytes`, `previous_sha256` and `current_sha256`. Here both sizes are 412 bytes but the digests differ, which reveals a swap to a different script of the same length. Each digest is the SHA-256 of the script's UTF-8 bytes in lowercase hex, so a few lines of Python can compare it with the live script:

```python
import hashlib

def matches(script_text, entry):
    raw = script_text.encode("utf-8")
    return (hashlib.sha256(raw).hexdigest() == entry["current_sha256"]
            and len(raw) == entry["current_size_bytes"])
```

When no script is set, the size is 0 and the digest is that of the empty string, so `matches("", entry)` tests whether the update left the environment without a script.

**The `environment_variables` entry.**

```json
{
  "type": "environment_variables",
  "previous_num_keys": 4,
  "current_num_keys": 5,
  "num_added_keys": 2,
  "num_removed_keys": 1,
  "num_changed_keys": 1
}
```

Four variables became five: two were added, one was removed, and one had its value changed. The engineer cannot learn which variables were involved, because names and values are never recorded.